**The `offline_access` scope in Claude Desktop gateway sign-in**

`offline_access` is the scope that Claude Desktop needs on the authorization request to refresh a user's LLM gateway token silently. If `scopes` is unset, the default `openid profile email offline_access` already covers it. The case to watch is `bearerTokenType: "id_token"`, which is the default, combined with an explicit `scopes` value. There the app doesn't add `offline_access` for you, so put it in your own list. Otherwise users get a new sign-in prompt whenever the ID token expires, commonly after about one hour.